Inference geography is a property of a Claude Managed Agents session (beta, header `managed-agents-2026-04-01`) that the workspace has to allow. When it isn't allowed for a session with async tools, `user.message` events get a 400, and an answer to a call might be refused with the same error. Interrupting the agent remains possible throughout. Allowing the geography again in the workspace is the fix.